To keep things simple, the maker of a browser-based Python playground allows one tool call per "fix it" click. Files never change, because that single call is spent on reading.

Fixing a syntax error with the text editor tool (`str_replace_based_edit_tool`) takes a look and then an edit. Asked about an error in `primes.py`, `claude-opus-5-6` first issues `view` on the file. Once the application returns the contents, the model finds the missing colon and calls `str_replace`, which swaps exact old text for new text:

```json
{
  "command": "str_replace",
  "path": "primes.py",
  "old_str": "for num in range(2, limit + 1)",
  "new_str": "for num in range(2, limit + 1):"
}
```

The playground needs a loop that answers the `view`, applies the replacement and returns that result too. Claude then explains what it found and what it changed.